`claude_plugin_security_scan_completed` is emitted on a Claude Enterprise organization's Compliance API Activity Feed when a plugin content scan ends with `status: completed`, whatever its `assessment`. A scan that ends `errored` emits no event. The event's `plugin_version` field is not a version ID, and no field of a plugin version in the Plugins API corresponds to it.